**One team, three ways of opening Claude Code**

Engineering manager Ngozi wants her whole team to have a custom pane in Claude Code. Her developers don't share a setup, though. Some live in the terminal, a designer who codes prefers the Claude Desktop app, and the front-end group stays in VS Code. She worries about building the feature three times.

A mod fits this team. A mod is a plugin of JavaScript or TypeScript event handlers that changes how Claude Code looks and behaves, and mods work in the Claude Code CLI, the Code tab of the Claude Desktop app, and the VS Code extension. That list covers each of her groups. If the team also uses `claude -p` or cloud sessions, she should check separately how mods behave there. A mod installs as a plugin from a marketplace, and it runs with each user's permissions.